The Day 1 table in the output template of the `/onboarding` skill, from Anthropic's HR plugin (`human-resources`) in the GitHub repository anthropics/knowledge-work-plugins, schedules a new hire's first day in seven slots. Each row gives a time, an activity and who the new hire spends it with:

```markdown
| Time | Activity | With |
|---|---|---|
| 9:00 | Welcome and orientation | Manager |
| 10:00 | IT setup and tool walkthrough | IT / Buddy |
| 11:00 | Team introductions | Team |
| 12:00 | Welcome lunch | Manager + Team |
| 1:30 | Company overview and values | Manager |
| 3:00 | Role expectations and 30/60/90 plan | Manager |
| 4:00 | Free time to explore tools and docs | Self |
```